**Telling Claude Desktop where a registered OAuth client signs in**

An administrator who has set `oauth.clientId` on a `managedMcpServers` entry can also state which authorization server the client belongs to. For Microsoft Entra ID, the pair to set is `oauth.tenantId` and `oauth.scope`. When the two endpoints are known, `oauth.authorizationUrl` and `oauth.tokenUrl` do the job together. The third choice is a single entry in `oauth.authorizationServer`. Only one of these choices is used for a given MCP server. If `oauth.authorizationServer` holds more than one entry, Claude Desktop discovers the authorization server and requires it to match one entry on that list.